**Is there something that makes Claude check its own code for security holes when it works from Slack?**

Yes. In Claude Tag, where Claude works in your Slack channels, Anthropic provides a plugin called **Security Guidance**. A plugin is a packaged set of skills, meaning reusable instructions for a tool or a process. This one has Claude review the code it writes, looking for vulnerabilities such as injection, cross-site scripting, and hardcoded secrets.

Know its limit before you rely on it: Security Guidance points out problems and proposes fixes, but a commit or a push still goes through even when it finds something. The plugin is also off by default, so it has to be added before it does anything in a channel.